**`MCP tools exceed the API's limit` in Claude Code**

`MCP tools exceed the API's limit` is a Claude Code runtime message about the tools supplied by MCP servers going beyond what the API allows. The feature to configure in response is tool search. It is a different problem from `N tools left out` in `/mcp`, which concerns invalid input schemas, and from the message about a tool name longer than 128 characters. The message and its remedy are the same in the CLI, the Desktop app and cloud sessions.